A chemist may want ADMET properties (absorption, distribution, metabolism, excretion, toxicity) predicted, a similarity search run, or structural alerts flagged. A protein scientist may need proteomics data quantitated and interpreted, a protein structure predicted, or homologs found. Anthropic presents the first set as cheminformatics use cases and lists the second set beside it, both as analysis work covered by Claude Science in the Claude Science product guide.